A quality manager forwards her write-ups to people who read only the top few lines. She would like the short version up front, with the supporting material after it.

Anthropic's Claude for Manufacturing plugin covers this with one optional question on report depth, asked in group 5 of its onboarding interview: "When I write up an NCR or an 8D, do you want the summary first with the detail behind it, or the full detail straight away?" An NCR is a nonconformance report, and an 8D is a structured root-cause and corrective-action write-up.

The answer is recorded as one of two values, `summary-first` or `full`. She would choose `summary-first`. It pays to answer rather than skip, because deferring the question means `full`, and her NCRs and 8Ds would then open with the full detail straight away.